**Hard limits on subagents with Claude Opus 5 in the Claude Agent SDK? Prompting alone isn't enough for us.**

Claude Code and the Claude Agent SDK offer deterministic caps, fixed limits on subagents (the helper agents a model launches). Two are environment variables: `CLAUDE_CODE_MAX_SUBAGENT_SPAWN_DEPTH` for depth and `CLAUDE_CODE_MAX_CONCURRENT_SUBAGENTS` for concurrency. The third, for spend, is the SDK's `max_budget_usd` option, which is spelled `maxBudgetUsd` in TypeScript.

Check your versions first, because older releases of Claude Code lack these caps. Update Claude Code, along with any SDK version you have pinned, before you point the harness at Claude Opus 5. The caps matter here because Claude Opus 5 delegates more readily than prior models.